While applying for a contract role, a web developer called Wei wants to show that he finished training in building with AI. His plan is to paste a screenshot of his quiz result into an email, though he suspects the client will want something that can be checked.

Wei passed the final quiz of AI Fluency for Builders, a Claude Academy course, with a score at or above the 80% pass mark. Passing added a completion badge to his account. In that account he can view the badge and share a verifiable link to it. The link suits his purpose better than a screenshot because it is verifiable, so Wei goes to his account, finds the AI Fluency for Builders badge, and sends its link to the client.